**Q: `[UNCERTAIN: ...]` tag in my legal-clinic output. What do I do with it?**

Research the point or ask your professor. In the legal-clinic plugin from Anthropic's claude-for-legal repository, an `[UNCERTAIN: ...]` flag is how an output signals that it is unsure about something. The `/ramp` skill, which onboards law clinic students each semester, teaches this under the heading "When uncertain, it says so." It treats the flag as a prompt to follow up, and it specifically warns students not to delete the flag and move on, since that removes the marker while the underlying question stays open.